An agent commits to a public repository without trouble, then hits an error on `git push`. In Claude Managed Agents (beta), that pattern is expected when the repository was mounted with no GitHub token, since cloning a public repository and committing locally need none. For a private repository the same gap shows up at the clone: the session is created, and then the clone fails. In both cases the missing piece is `authorization_token` on the `github_repository` resource.